**`session_ids` in a dream's `sessions` input**

`session_ids` lists the sessions whose transcripts a dream reads. It sits in the `sessions` entry of `inputs` in a request to the Claude API's beta endpoint `POST /v1/dreams`, which starts a job (a dream) that reorganizes a memory store. The array takes 1 to 100 IDs of the form `sesn_...`, with no duplicates, and every session must be in the same workspace as the dream. Responses give the IDs in sorted order.

```json
{"type": "sessions", "session_ids": ["sesn_...a", "sesn_...b"]}
```

Those two IDs are placeholders.